**All my "anyone with the link" artifact shares die automatically when I migrate my personal Claude account, so there's nothing to clean up, correct?**

Don't count on that. Public links to artifacts shared with anyone who has the link usually stop working when a personal Claude account moves into a Team or Enterprise organization, but some shared links may keep working. After the personal account closes, you can't change sharing anymore. So before you migrate, turn off sharing on every artifact you don't want left shared. The link and the artifact are separate matters: even when the link stops working, the artifact itself can still move, as a private copy.